**Q: Mockups from claude.ai/design versus mockups made in a conversation: same encryption under Claude Enterprise CMEK?**

Not necessarily. Coverage by your customer-managed encryption key (CMEK) depends on where the Claude Design content lives.

- **In conversations and the Artifacts tab:** Claude Design content is encrypted with your key, as artifact content.
- **In the standalone Claude Design app at claude.ai/design:** This app is retired, and its data might not be encrypted under your key.

Don't count older work from the standalone app as protected by your key. Anthropic's support article "Move from standalone Claude Design to Claude" explains what happens to that data.